**`BatchListPage` in the Anthropic Java SDK**

`BatchListPage`, from the package `com.anthropic.models.messages.batches`, is the return type of `client.messages().batches().list()` on the synchronous client of the Anthropic Java SDK. It represents a page of Claude API message batches. Calling `autoPager()` on it gives an Iterable, which an enhanced `for` loop accepts directly. The loop covers the batches on all pages, since additional pages are fetched automatically.

```java
import com.anthropic.models.messages.batches.BatchListPage;
import com.anthropic.models.messages.batches.MessageBatch;

BatchListPage page = client.messages().batches().list();

for (MessageBatch batch : page.autoPager()) {
    System.out.println(batch);
}
```